The sample run in the tabular-review skill (corporate-legal plugin, Anthropic's claude-for-legal repository) tests the column schema on a few documents and has Claude look for three signs of trouble. A column where most answers are `unclear` has an ambiguous prompt that should be rewritten. A `classify` column whose answers don't fit its fixed options needs more options or a change to `free`, the short free-text type. A `verbatim` column returning paraphrases needs reinforcement that it must be character-for-character.